References often arrive as bare identifiers of mixed kinds, with no bibliographic details attached. A list might contain a DOI, a PMID, a PMCID, an ISBN, an arXiv identifier, an ISSN, a NASA ADS bibcode or a WHO IRIS URL. Each of those eight identifier types can be resolved into structured bibliographic metadata by Scholar Sidekick, the citation plugin listed in the Claude marketplace.